**Telling the agent how to use a store in one session**

A developer wants a review agent to check past mistakes before commenting, but only in today's session. Explaining where the memory store lives is unnecessary: Claude Managed Agents already puts a short note per attached store into the system prompt, stating the display name, mount path, access mode, and store `description`. What the developer adds is the session-specific direction, up to 4,096 characters, and it appears in that same note. The optional field that holds it is `instructions` (`Instructions` in C# and Go) on the memory store's resource entry. Memory stores, which persist text across sessions, are in beta.